A new hire on a pharmaceutical regulatory team keeps mixing up which numbered federal regulation governs testing a drug, applying for approval, and making it.

The drug/biologics resource table in the clinical-trial-protocol skill, published in Anthropic's anthropics/healthcare repository, pairs each FDA regulation with its subject so that Claude knows which to use when:

- 21 CFR 312 covers IND (Investigational New Drug) requirements and regulations.
- 21 CFR 314 covers NDA (New Drug Application) regulations.
- 21 CFR 601 covers BLA (Biologics License Application) regulations.
- 21 CFR 210-211, labeled cGMP, covers manufacturing requirements.

For a manufacturing question the table leads to Parts 210-211, while a biologics license question leads to Part 601. The table belongs to Step 2.2 of the skill's research reference, which runs only when the intervention type is "drug" or "biologics".